A backend developer named Tomasz maintains a booking system split across a web front end, an API service, and a shared library, each in its own repository. His pattern-matching scanner reports nothing, yet he suspects that user input accepted in one repository ends up somewhere dangerous in another.

Claude Security, in beta for users on Claude Enterprise plans, is suited to this kind of problem because it scans a codebase holistically. It understands how the code fits together, and it traces data flows both across files and across the repositories in a project. With his three repositories connected to one project, Claude Security can follow data from one component to the next. That is how it identifies complex vulnerabilities and bugs involving multiple components, which traditional rules-based scanners cannot detect.